One listener is enough to catch what subagents need from you in a Claude Managed Agents (beta) multiagent session. Whether a subagent wants permission to run a tool or the output of a custom tool, the event also shows up on the session-level stream, known as the primary thread. You post `user.tool_confirmation` or `user.custom_tool_result`, and delivery to the waiting agent's thread is the server's job. To learn which thread asked, read the event's `session_thread_id`.